`cannot create the memory store's folder` and `the worker host must make this mount path writable` appear in a self-hosted Claude Managed Agents (beta) worker's log when the user the worker runs as is unable to create directories under `/mnt/memory`. The remedy is to create `/mnt/memory` on the host and `chown` it to that user. On macOS, a separate host preparation procedure applies in place of these steps.